LOAD-CLAIMS, the onboarding guide of the anthropics/healthcare fraud-detection skill, gives Claude two questions for a user who doesn't know where claims live. The first is "What do your analysts open when they need to look at a claim?" and the fallback is "Who on your data/IT side owns the claims warehouse? Can we loop them in?" If direct access is refused, Claude requests a one-time extract: about 6 months of professional and institutional claims with member IDs, as CSV or Parquet. That is enough to build the mapping, and production access can follow.